A freelance developer is building a workflow that strings several Zoom calls together. She has two places open in the Zoom plugin from anthropics/knowledge-work-plugins, a table of endpoints and a folder of samples, and she wonders which one to copy URL paths from.

The plugin's Video SDK API reference, `video-sdk-api.md`, assigns each a job. The reference file is for endpoint discovery and inventory, that is, finding which endpoints exist and how their paths are written. The `examples/` directory of the `rest-api` skill, which the reference names as `../examples/`, is for orchestration patterns, meaning how calls are combined. The reference says the examples are not the canonical source of path names.

Paths in the reference file are generated from the official Zoom API Hub `paths` object. She can borrow the flow from an example and take each path, such as `/videosdk/sessions/{sessionId}/status`, from `video-sdk-api.md`.